**Seeing when an identity provider connection was added**

An administrator who adds an identity provider connection to a parent organization leaves a record in the Claude Compliance API activity feed, which is read with GET `/v1/compliance/activities`. The record states what the administrator called the connection, in the string `display_name`, and which connection was created, in the string `idp_connection_id` (IDs look like "idpc_01Ab..."). The activity type to look for is `org_idp_connection_created`, and its object in the response `data` array is `OrgIdpConnectionCreated`.